**Q: The remote MCP server I'm adding to Claude Desktop on 3P makes users log in with OAuth. Where do I configure that, and what are my choices?**

Configure it in the `oauth` setting of the server's entry in `managedMcpServers`. It applies to remote entries, meaning those whose `transport` is `http` or `sse`, and it offers three approaches:

1. **Register a client automatically.** This is dynamic client registration, which the in-app configuration window calls **Auto-register (dynamic client registration)**. Writing `"oauth": true` selects it.
2. **Use your organization's own client ID.** The window calls this **Bring your own client**. Choose it when the provider requires an OAuth client that you register, and set `clientId`.
3. **Use an Anthropic-hosted client identity.**